**Q: I'm new to Claude Security. Can two projects cover the same code, and where would I see that someone changed the rule?**

That depends on the organization's Claude Security "Overlapping projects" setting, which controls whether more than one project may cover the same code. Its default is off.

Changes show up in the Claude Compliance API. In the `GET /v1/compliance/activities` response, a `ClaudeOrganizationSettingsUpdated` activity lists the change in its `updates` array under type `claude_security_overlapping_projects_enabled`. `previous_value` is the value immediately before the change and `current_value` the value immediately after it. Either one can be null: a null `previous_value` means the setting had not been set for the organization, and a null `current_value` means it is not set now. In both cases the default (off) is what applies.